Scenarios A, B, B2 and C in the math reference of Anthropic's `k12-lesson-differentiation` skill describe where the lesson to be differentiated comes from. In Scenario A, a lesson was produced or discussed earlier in the conversation, and Claude is to use it directly without asking the teacher to share it again. Scenario B covers an uploaded lesson, and Scenario B2 a lesson linked by URL. In Scenario C no lesson is present, so Claude asks before proceeding, inviting the teacher to paste one, share a file, or give the grade, topic and standard.